Dana's agent sorts incoming vendor applications into approve, reject or escalate by reading records and applying written rules. A colleague proposes letting Claude run code as well, on the theory that it might save money.

The Claude API code execution tool helps only when the loop has numeric work for it to take over. Without such work, it adds tokens to every request. The Claude Cookbook's claims-adjudication eval (August 9, 2026) attached it to a cached Sonnet agent at medium effort. Cost rose from about $0.050 to about $0.058–$0.059 per task, while the pass rate stayed at 10/10. Dana's loop is judgment over text, so she should leave the tool off. If real calculation arrives later, she can append it to her Python tool list and rerun her eval:

```python
code_exec = {"type": "code_execution_20260120", "name": "code_execution"}
tools = TOOLS + [code_exec]
```